**Viewing ZoomVirtualAgent knowledge bases and articles**

For an app to view a user's knowledge bases and articles, Zoom offers the Get article, Get articles and Get sync APIs. The Zoom plugin in `anthropics/knowledge-work-plugins` maps Zoom's classic OAuth scopes to their APIs in `classic-scopes.md`, and there these three calls sit in the ZoomVirtualAgent category. The scope that carries them is named `zva:read:km_kbs`.